After a weekend of work, Oskar has a packaged tool that lets Claude Desktop drive his local Docker setup. He goes looking for a way to get the package listed in the Claude directory so his twelve coworkers can find it there.

That route is closed for this format. His package is an MCP Bundle (`.mcpb`), a zip archive with a local MCP server and a `manifest.json`. Desktop extension listings in the directory are deprecated, and the directory no longer accepts MCPB submissions. Users install the `.mcpb` file themselves in Claude Desktop. Oskar therefore gives the file to his coworkers, and each of them installs it on their own system, for example by double-clicking it. If he later wants a directory presence for the same local server, he includes the server in a plugin and submits the plugin.